Samira remembers pressing the left arrow to step out of a file's changes in Claude Code and return to the list of files. On her updated install, that key no longer takes her back.

She uses the earlier diff viewer, which `/diff` opens outside fullscreen rendering once the `cc-plugin-diff` mod is disabled in `/plugin`. The action she relied on is `diff:back` in the `DiffDialog` keybinding context. Its default of Left in the detail view was removed in v2.1.203, and it is now unbound. Escape performs the back action through `diff:dismiss`, returning from the detail view to the file list.

Escape is enough, but she can give `diff:back` a key in `~/.claude/keybindings.json`:

```json
{
  "bindings": [
    {
      "context": "DiffDialog",
      "bindings": {
        "h": "diff:back"
      }
    }
  ]
}
```